The `beta.messages` namespace on an Anthropic SDK client is where the tool runner lives, the beta helper that automates Claude's tool loop. Python spells the method `client.beta.messages.tool_runner(...)`, and TypeScript spells it `client.beta.messages.toolRunner({...})`. Each call supplies `model`, `max_tokens`, `tools`, and `messages`. Tools built with the SDK helpers go straight into `tools`; below, `get_weather` is a function decorated with `@beta_tool`.

```python
runner = client.beta.messages.tool_runner(
    model="claude-opus-5-6",
    max_tokens=1024,
    tools=[get_weather],
    messages=[{"role": "user", "content": "What's the weather like in Paris?"}],
)
```